A `null` value in a Claude API Messages response can simply mean that the request did not opt in to cache diagnostics. This is the case for the `diagnostics` field, which `POST /v1/messages` has always returned since September 23, 2026. Code should check the value, because the presence of the key does not show that the request included the `diagnostics` object. Requests with the `cache-diagnosis-2026-04-07` beta header got this behavior earlier, on September 18, 2026; before then, their responses omitted the field in that case.